The "Resume this session with" hint is the line Claude Code shows at exit. In version 2.1.317 it was improved to repeat the flags the session was launched with, placing them ahead of `--resume`. For a session started with `--chrome --debug`, for example, the hint includes those two flags before `--resume`.